**Troubleshooting: no `update` method on organization rate limits (Anthropic Rust SDK, beta)**

**Symptom.** Rust code that chains `update` onto `client.beta().organization().rate_limits()` finds no such method.

**Cause.** The organization-level resource only reads. Its single method is `list(RateLimitListParams)`, which sends `GET /v1/organizations/rate_limits` and, when awaited, returns `Page<BetaOrganizationRateLimit>`.

**Fix.** Rate limits have an `update` method only at the workspace level. Insert `workspaces()` into the chain:

```rust
// params: RateLimitUpdateParams; awaiting returns BetaWorkspaceRateLimit
client.beta().organization().workspaces().rate_limits().update(params).await
```

This call sends `POST /v1/organizations/workspaces/{workspace_id}/rate_limits/{rate_limit_id}`, so it targets one rate limit in one workspace. The same resource has one other method, `list(RateLimitListParams)`, which sends `GET /v1/organizations/workspaces/{workspace_id}/rate_limits` and returns `Page<BetaWorkspaceRateLimit>`. The two `list` methods differ in their item type: `BetaWorkspaceRateLimit` for a workspace and `BetaOrganizationRateLimit` for the organization.

**Settings that can be changed organization-wide.** Two neighboring beta resources do accept updates at the organization level, with no ID in the path:

- `client.beta().organization().compliance_settings()` has `retrieve(ComplianceSettingRetrieveParams)` and `update(ComplianceSettingUpdateParams)`. They send `GET` and `POST` to `/v1/organizations/compliance_settings`, and both return `BetaComplianceSettings`.
- `client.beta().organization().ip_allowlist()` has `retrieve(IpAllowlistRetrieveParams)` and `update(IpAllowlistUpdateParams)`. They send `GET` and `POST` to `/v1/organizations/ip_allowlist`, and both return `BetaIpAllowlist`.

These two resources are read with `retrieve`, whereas both rate limit resources are read with `list`.